The **Requests** tab in admin settings on claude.ai is where an admin approves a credential that a teammate submitted through a Claude Tag setup link, the link that lets someone else enter a service's secret for Claude to use from Slack. The tab is under **Notifications** or the bell at the top; in Enterprise organizations that have **Home**, it is under **Home**. Click **Review** on the **Approval needed** row, then click **Approve** or **Reject**. The credential becomes active only after approval.